No supplier receives anything, and the ERP is not written to, when a buyer's sourcing choice is recorded in Anthropic's claude-for-manufacturing plugin. An award notice and regret notes are prepared only if the buyer wants them, and then as drafts, the same as any other supplier email. These limits apply to the selection record, which the plugin's supplier-bid contract treats as neither a purchase order nor an award notice.